Start, Build, and Scale are the three Claude API usage tiers that resulted from a consolidation on June 26, 2026. The same update raised rate limits so that Claude Sonnet and Claude Haiku limits match Claude Opus at every tier. Most organizations moved to a higher tier, none received lower limits than before, and no action was required. The Claude Console displays an organization's tier and current limits at platform.claude.com/settings/limits.